**`fdis_`, `svac_`, `wrkspc_`, `fdrl_`: too many prefixes. Where does each ID go when federating a SPIFFE workload with the Claude API?**

Three of them go inside the federation rule, and the fourth identifies the rule itself. These are the relevant fields from Anthropic's example rule:

```json
"issuer_id": "fdis_...",
"target": {
  "type": "service_account",
  "service_account_id": "svac_..."
},
"workspace_id": "wrkspc_...",
"oauth_scope": "workspace:developer"
```

`fdis_...` is the federation issuer you registered for SPIRE. `svac_...` is the Anthropic service account that the workload maps to, and `wrkspc_...` is the workspace. The example sets the scope to `workspace:developer`. The rule's own `fdrl_...` ID belongs on the workload side, in the `ANTHROPIC_FEDERATION_RULE_ID` environment variable.